**Glossary: response-side terms in the Anthropic Go SDK**

These terms describe how the Anthropic Go SDK (`github.com/anthropics/anthropic-sdk-go/v2`) hands data from the Claude API back to Go code. In the snippets, `res` is a response struct, and `animal` is an illustrative union of a `Dog` and a `Cat`.

**`JSON` field.** A nested struct on every response type, tagged `json:"-"`. It holds metadata: one entry per property, named like the property, plus `ExtraFields`.

**`respjson.Field`.** The type of each metadata entry, such as `res.JSON.Name`. It has the methods `.Valid()` and `.Raw()`.

**`.Valid()`.** True only if the property arrived, was not `null`, and unmarshaled successfully. A false result has three possible causes and does not reveal which one applies.

**`.Raw()`.** The raw JSON of the property. It separates cases that `.Valid()` merges.

**`respjson.Null` and `respjson.Omitted`.** The values to compare `.Raw()` against. The first equals `"null"` and marks an explicit null. The second equals `""` and marks a property that the response left out.

**`ExtraFields`.** A `map[string]respjson.Field`, keyed by JSON name, that collects properties the struct does not declare. It gives access to API features that the SDK has no field for yet:

```go
body := res.JSON.ExtraFields["my_unexpected_field"].Raw()
```

**Response union.** A value that can be one of several variants, modeled as a single flattened struct. The fields of all object variants sit side by side, so `animal.Owner.Address.ZipCode` works without a conversion.

**`Of`-prefixed field.** In a response union, the place where a primitive variant is stored. It sits beside the object properties and carries the tag `json:"...,inline"`.